**Chat-only seats and Standard/Premium seats on Claude Enterprise**

Chat-only seats and Standard/Premium seats belong to two legacy Claude Enterprise plan types. They are no longer available for new contracts. Both legacy plan types transition to the single Enterprise seat, the one seat type of usage-based Enterprise plans, at their next renewal. HIPAA-ready Enterprise organizations are the exception and keep separate Chat and Chat + Claude Code seat types.